Rosa's TypeScript app writes walking-tour scripts with Claude on Vertex. She intends to raise `@anthropic-ai/sdk` to 1.0.0 for Claude API version `2026-10-21` now and leave `@anthropic-ai/vertex-sdk` on its pre-1 release until next month.

The version requirements work against that plan. At v1, `@anthropic-ai/vertex-sdk` needs v1 of `@anthropic-ai/sdk`, while its earlier versions need a core version below 1. If Rosa upgrades only the core, her package manager satisfies the old Vertex package by installing a second, older copy of `@anthropic-ai/sdk` for it. Moving both packages to v1 in one upgrade avoids the duplicate.

The same pairing holds for `@anthropic-ai/bedrock-sdk`, `@anthropic-ai/foundry-sdk`, `@anthropic-ai/aws-sdk` and `@anthropic-ai/google-cloud-sdk`. On Amazon Bedrock, `2026-10-21` is available only for Claude 4.7 and later models, so calls to models numbered 4.6 or lower keep today's SDK version.